A developer automating slide cleanup for a research team needs to tell free-standing captions apart from ordinary rectangles, then adjust their font size.

According to the PowerPoint XML Reference of the pitch-deck skill (Pitch Agent plugin, anthropics/financial-services), a text box is flagged by `<p:cNvSpPr txBox="1"/>`. Its geometry is `prst="rect"` and it has `<a:noFill/>` instead of a fill color. The words live in `<p:txBody>`:

```xml
<p:txBody>
  <a:bodyPr wrap="square" rtlCol="0">
    <a:spAutoFit/>
  </a:bodyPr>
  <a:lstStyle/>
  <a:p>
    <a:r>
      <a:rPr lang="en-US" sz="1400" dirty="0"/>
      <a:t>Text content here</a:t>
    </a:r>
  </a:p>
</p:txBody>
```

The order is `<a:bodyPr>`, then `<a:lstStyle/>`, then paragraphs. Each paragraph `<a:p>` is made of runs `<a:r>`, and each run has its properties in `<a:rPr>` and its text in `<a:t>`. He checks the `txBox` flag and looks at `<a:rPr>` for `sz`. Adding new text boxes is a job the reference assigns to python-pptx, not raw XML.